Which changes actually reduced cost when Claude Code automated the work? On earlier models, Anthropic saw a search save money by dropping effort and stepping down a model tier, while its edits to the prompt gave nothing that lasted. Caching helped too. Cost per task went down, and the dip in pass rate was smaller than the variation between identical runs. Those cache breakpoints came from the Claude API skill's `/claude-api cost-optimize` command, and the benchmark for all of these results was tau2-bench retail.